Thirty functions power a hotel front-desk agent, from charging a card to looking up pool hours, and all of them have exact argument checking switched on. Requests now fail with `Schema is too complex for compilation.`

Strict tool use (`strict: true`) is part of structured outputs on the Claude API, which has complexity limits. For this message, or on hitting those limits, three strategies apply in order:

1. Keep strict mode only where a schema violation causes real problems, such as card charges. Simpler tools like pool hours can rely on Claude's natural adherence.
2. Flatten nested structures where possible, because deeply nested objects with optional fields compound the complexity.
3. Divide the strict tools across separate requests or subagents, perhaps billing apart from housekeeping.

On Claude 5.5 and earlier models, optional parameters should be reduced as well. Persistent problems with a valid schema can go to support, with the schema definition attached.